Aisha, a home baker, asks Claude aloud how to scale a recipe while her mixer runs. Claude keeps getting her words wrong, so she repeats herself faster and faster.

She is using voice mode, Claude's beta feature for spoken conversations on all plans, and three checks address poor recognition. The first is her surroundings: she should move somewhere reasonably quiet or switch to push-to-talk, where she holds a button while speaking and releases it when done. The default hands-free mode listens continuously and works best in quiet. Second, she should confirm that her device's microphone permissions are turned on for Claude. Third, she should speak clearly and at a normal pace instead of rushing.